`ant auth login` yields credentials with two uses. They serve the `ant` CLI's own commands, and they also authenticate HTTP requests sent straight to the Claude API by `curl` or a different client. This Messages API call relies on them:

```bash
curl https://api.anthropic.com/v1/messages \
  -H "Authorization: Bearer $(ant auth print-credentials --access-token)" \
  -H "anthropic-version: 2026-10-21" \
  -H "content-type: application/json" \
  -d '{
    "model": "claude-opus-5-6",
    "max_tokens": 256,
    "messages": [{"role": "user", "content": "hi"}]
  }'
```

The exception is CI, where jobs should authenticate through Workload Identity Federation.